**Q: For the TRES ASC 845 swap skill, I assume GraphQL variables go in plain snake_case, like `timestamp_gte`?**

No. The tres-asc845-swap-reprice-skill, from the TRES Finance plugin for Claude Code, requires camelCase for variable keys and for nested input fields. The start of a date range is written `timestamp_Gte`, not `timestamp_gte`. The rule covers all of the skill's GraphQL calls, and those calls go through one route: the `execute` tool of the MCP server named `user-tres-finance`. For that reason the skill lists the TRES Finance MCP connector as a requirement.